A quality engineer at a machining shop is filling out a customer's corrective action report after a batch of parts came back out of tolerance. She has already written down the actions that deal with this batch's cause, and the form now asks her for a separate prevention step. It looks to her like the same question asked twice.

The two steps differ in scope. In the 8D (eight disciplines) format drafted by the root-cause-capa skill of the Claude for Manufacturing plugin, D5 holds the chosen corrective actions and D7 covers preventing recurrence. The skill's reference states it briefly: "D5 fixes this problem. D7 stops the class of problem." Her D5 entries should each address the root cause in D4 and name the link in the causal chain they break. Her D7 entry should be the system-level change that keeps this whole class of problem from returning.